A university robotics club is choosing one coding assistant for all its members. The treasurer writes code on a MacBook, two members run Linux on their laptops, and the newest recruit has a Windows PC. Before anyone commits, the club president wants to be sure that nobody gets left out because of the operating system on their machine.

Claude Code, Anthropic's coding product for tasks such as bug fixes, tests and multi-day migrations, is available for macOS, Linux and Windows. That list covers every machine in the club: macOS for the treasurer's MacBook, Linux for the two laptops and Windows for the recruit's PC. The president can recommend Claude Code without asking any member to switch operating systems.